`ANTHROPIC_IDENTITY_TOKEN_FILE` tells the Anthropic SDK where spiffe-helper writes a SPIFFE workload's JWT-SVID identity token, for example `/var/run/secrets/anthropic.com/token`. Set it together with `ANTHROPIC_FEDERATION_RULE_ID`, `ANTHROPIC_ORGANIZATION_ID`, `ANTHROPIC_SERVICE_ACCOUNT_ID`, and `ANTHROPIC_WORKSPACE_ID`. The SDK reads the file at each token exchange, so the latest rotated token is always used. With those variables present, the Python client for the Claude API takes no arguments:

```python
import anthropic

client = anthropic.Anthropic()

message = client.messages.create(
    model="claude-opus-5-6",
    max_tokens=1024,
    messages=[{"role": "user", "content": "Hello, Claude"}],
)
```